**Large documents and search results versus the context window**

Large documents and search results can end a session on a self-hosted Claude Managed Agents server. The measure that counts is the model's context window, the amount of content the model can hold at once. Keep each document and each search result small enough to fit within it, for instance by sending the relevant chapter of a manual and not the whole book.